**Claude accounts and Claude Console accounts: two accounts, one email address**

Anthropic offers two kinds of account that are easy to confuse. The first is the Claude account, which sits on one of five plans: free, Pro, Max, Team, or Enterprise. The second is the Claude Console account, often shortened to Console account, which is the account a person uses to access the Claude API.

A person is allowed to hold both, and both can be registered to the same email address. Someone who already has a Claude account under dana@example.com does not need a second address to get a Console account. The plan makes no difference to this rule. A free Claude account can sit beside a Console account under one address, and so can a Pro, Max, Team, or Enterprise account.

Sharing an address does not turn the two into a single account. The Claude account and the Console account operate independently of each other, even when the email on both is identical. Dana, in the example above, has two accounts that happen to carry the same address: one that holds her Claude plan and one that gives her access to the Claude API.

To tell which account is under discussion, look at what it is attached to. A plan name such as Pro or Enterprise refers to the Claude account. Access to the Claude API refers to the Console account.